A spending dashboard that shows $113 where Claude Code's estimated cost was really $1.13 has skipped a division by 100. The Claude Code Analytics API reports each model's estimated cost in cents, even though the currency code beside it always reads `USD`. The cent value is `estimated_cost.amount` and the code is `estimated_cost.currency`, both found in entries of a record's `model_breakdown` array. Converting one such `entry` in Python:

```python
dollars = entry["estimated_cost"]["amount"] / 100  # 113 -> 1.13
```